After installing or updating the sandbox chart, an operator of self-hosted Claude Managed Agents on Kubernetes will want proof that the class for `runc`, the standard container runtime, is in place. The check opens with running a session, which starts a sandbox. The value to look for next is a handler of `runc` on the RuntimeClass, and this command displays it:

```bash
kubectl get runtimeclass runc
```